**Question:** Our SPIRE OIDC Discovery Provider is live and workloads can fetch tokens. What connects those tokens to Claude API access?

**Answer:** Workload Identity Federation (WIF) does, in three steps:

1. Register the provider's OIDC discovery URL with Anthropic as a federation issuer. The URL must be public HTTPS, and it must be the value your tokens carry in `iss` (SPIRE Server's `jwt_issuer` setting).
2. Write a federation rule that matches the workload's SPIFFE ID, the `spiffe://<trust-domain>/<path>` URI found in the token's `sub` claim.
3. Have the workload present its JWT-SVID, the signed JWT that SPIRE issues, to Anthropic's token-exchange endpoint.

Fetch that JWT-SVID with the audience `https://api.anthropic.com`. X.509-SVIDs aren't accepted. You also need Claude Console permission to create service accounts, federation issuers and federation rules.